The `max_idle` option of `EnvironmentWorker` (TypeScript: `maxIdleMs`; Go: `MaxIdle`) and the `ant` CLI flag `--max-idle` control how long a self-hosted Claude Managed Agents worker (beta) waits on an idle session before finishing with it. Both default to 60 seconds, and idle time with a `requires_action` stop reason is excluded. For `EnvironmentWorker`, the values are:

| SDK | Five minutes | No limit |
| --- | --- | --- |
| Python | `300` | `None` |
| TypeScript | `300_000` | `0` |
| Go | `anthropic.Ptr(5 * time.Minute)` | `new(time.Duration)` |